**Prerequisites for renewing an expired MCP tunnel certificate**

Before renewing the server certificate that the setup component issues for a Claude Enterprise MCP tunnel, look at how the last setup run ended. A failed run means setup has to be run again ahead of the renewal. Docker Compose installs have an even earlier check: when the whole `data/` directory has been lost, recreate it before anything else. Docker can signal that loss with `bind source path does not exist`.